**Choosing a non-default workspace for 30-day retention**

Thirty-day retention is enabled one workspace at a time in the Claude Console, which lets an organization with legacy zero data retention (Legacy ZDR) call Covered Models like Claude Opus 5.6 from that workspace. Sometimes the setting has to go on a workspace other than the default one. The signal for this is a Console statement that the default workspace's retention is managed at the organization level.